After lunch, a developer at a solar installer follows a Claude Console link to continue setting up her quote-checking assistant and lands among projects from a different team. Her browser was signed in to another Anthropic organization, and each Console link opens in whichever organization the browser is signed in to.

On Claude Models on Google Cloud (Anthropic managed), the entry point is the Google Cloud console. Before following any Console link, including those used to set up Enterprise Frontier Safeguards (in beta), she should:

1. Go to https://console.cloud.google.com/agent-platform/claude-platform.
2. Select her project.
3. Select **Anthropic managed**.
4. Click **Open Claude Console**.

She can then confirm the result under **Settings** > **Organization**, where **Google Cloud project number** must show the project's number, not its ID.